Changing which model answers, or how much it thinks, starts with a click on the model name in the Claude Code VS Code extension. Deciding when Claude asks for permission is the job of the mode name, for example **Auto**. Running commands, adjusting settings, and switching accounts go through the command menu behind **/**. Files are attached with **+**, and the arrow submits your message. Each of these controls belongs to the prompt box at the bottom of the chat panel.